A `search_result` content block in the Claude Messages API supplies your own content for Claude to cite, and its `content` array accepts more than one text block. Each entry has the form `{"type": "text", "text": "..."}`. All entries share the result's single `source` and `title`, so one document can be divided by topic:

```json
{
  "type": "search_result",
  "source": "https://docs.company.com/api-guide",
  "title": "API Documentation",
  "content": [
    {"type": "text", "text": "Authentication: All API requests require an API key."},
    {"type": "text", "text": "Rate Limits: The API allows 1000 requests per hour per key."},
    {"type": "text", "text": "Error Handling: The API returns standard HTTP status codes."}
  ],
  "citations": {"enabled": true}
}
```